**Who do I talk to about trying self-hosted Claude Managed Agents? We'd like agents to reach MCP servers on our own network.**

Your Anthropic account team. Access to self-hosted Claude Managed Agents is granted on request, and the request goes through them.

Check first whether you're already covered. If you're a member of a Claude Console organization that has access, sign in to the Claude Console at https://platform.claude.com and switch to that organization.

For your use case, the self-hosted server connects to Model Context Protocol (MCP) servers from inside your network, limited to the hosts you put on its allowlist.